**Upgrading from Claude Fable 5.1 to Fable 5.2 shouldn't change where effort is available, should it? Newer usually means wider.**

Here the newer model is listed in one place fewer. Claude Fable 5.1 and Claude Fable 5 are listed for effort on every cloud platform and API except Microsoft Foundry (hosted on Azure). Claude Fable 5.2 shares that Azure gap and is also missing from the Amazon Bedrock Messages API list.

So if you send Messages API requests with `output_config.effort` (the setting for how many tokens Claude spends) on Amazon Bedrock, the Fable models listed are 5.1 and 5. Claude Fable 5.2 is listed for Managed Agents on Amazon Bedrock, and for the Messages API on Amazon Bedrock (bedrock-runtime) and Claude Platform on AWS.